**Which Jira tools come with the Atlassian connector for Claude? Exact names, please.**

The Atlassian connector in the Claude marketplace, Atlassian's Rovo MCP Server, lists six tools for Jira issues:

- `getJiraIssue`
- `createJiraIssue`
- `editJiraIssue`
- `transitionJiraIssue`
- `addOrEditJiraIssueComment`
- `searchJiraIssuesUsingJql`

Going by their names, they cover fetching, creating, editing and transitioning an issue, adding or editing a comment on one, and searching for issues. None of the six names refers to deletion; the listing says Jira delete and project-administration tools are off unless the organization admin enables them. Which read, write and delete operations are available at all is set in the admin's Rovo MCP server settings.